`footer:dismiss` is an action name in Claude Code's `Footer` keybinding context that no longer does anything. It is unbound, and binding a key to it has no effect. A `keybindings.json` that names it remains valid, so the entry can stay in the file. Before v2.1.281, Backspace and Delete were bound to `footer:dismiss` and dismissed the selected artifact link from the footer.